Ravi's runners have long supplied a rotating token to the corporate proxy. This week he points them at the company's self-hosted Agent Proxy as well, keeps the old token setting in place, and startup fails.

The Claude Code self-hosted runner, which runs cloud sessions inside your network (public beta on Team and Enterprise plans), rejects that combination. A proxy-authorization flag is either `--proxy-authorization-command` or `--proxy-authorization-file`, both available in Claude Code v2.1.238 or later for supplying a `Proxy-Authorization` header value. If one is set together with `--agent-proxy-url`, or with the environment variable form of `--agent-proxy-url`, the runner refuses to start. It makes this check before contacting the proxy or the control plane.

Behind a self-hosted Agent Proxy, Ravi needs two changes: remove the proxy-authorization flag, and give the runner a direct path to the Agent Proxy.